In a Get Project Usage response, `project_name` (Java and PHP: `projectName`; C# and Go: `ProjectName`) is empty for a private project, a deleted project, or a project with no name. The empty form is `null`, which is `None` in Python, `nil` in Ruby, `Optional.empty()` in Java, and `""` in Go. Get Project Usage is the name lookup for `chan_` IDs in reports from Claude Platform's beta Usage and Cost Analytics API, so some of those IDs might not be matched to names.